**Q: We're still pinned to `claude-opus-4-5-20251101` and `claude-sonnet-4-6`. Are those too old to do the scratch-work-before-answering thing?**

Neither is too old. The feature is called thinking, and it is available on every Claude model, on every supported platform. Both of your models support it, as do `claude-haiku-4-5-20251001`, `claude-opus-5-6`, `claude-sonnet-5-6` and `claude-fable-5-2`.

Two things do change from model to model in the Messages API: whether thinking is on by default, and which values the `thinking` field accepts. For instance, `{"type": "disabled"}` works only on models that accept it, and extended thinking, a fixed token budget, is deprecated and belongs to earlier models. Check the default and the accepted values for each model that you pin.